**Does typed SDK code send different JSON for tool settings?**

No. An entry that adjusts a built-in Claude Managed Agents (beta) tool serializes to the same JSON regardless of how the SDK types it. What varies is construction. With plain dictionaries or hashes you write the keys directly, as in Python's `{"name": "web_fetch", "enabled": False}`. With typed values you build the entry from the member type belonging to that tool. Those members, one per built-in tool, form a union discriminated by `type`, which serves as the element type of `configs`, or `Configs` in C# and Go.